**Why a path-based SPIRE entry may need an agent change**

An engineer registers a bare-metal service in SPIRE so that it can obtain an identity for the Claude API. Selecting the service by user ID is done with a selector such as `unix:uid:1000`. Selecting it by path, with `unix:path`, depends on something outside the registration entry itself. The SPIRE Agent's unix workload attestor must be configured to support it, and the required line in that attestor's configuration is `discover_workload_path = true`.